Zero data retention (ZDR) is an Anthropic arrangement that only some customers can have. Two groups may qualify: customers of Claude Platform (the Claude API) and customers of Claude Code for Enterprise. Belonging to one of those groups is not enough, since every arrangement is subject to Anthropic's approval. Once ZDR is in place, Anthropic does not store the customer's inputs or outputs, except where needed to comply with law or combat misuse or harm.